A backend developer named Kofi wrote a Python function that lets Claude look up the weather. It returns a Pydantic model, and the text reaching the model is raw JSON. He wants tidy, hand-formatted lines without losing the machine-readable data.

The Python SDK for the Model Context Protocol (MCP), version 2.4.0 or higher, handles this when the tool returns a `CallToolResult`. Returning the model alone sends its JSON as the text, whereas a `CallToolResult` sends formatted text next to the structured data:

```python
return CallToolResult(
    content=[TextContent(type="text", text="\n---\n".join(format_period(period) for period in forecast.periods))],
    structured_content=forecast.model_dump(mode="json"),
)
```

Here `forecast` is an instance of `Forecast`, the Pydantic model describing the tool's output, and `format_period` is Kofi's own helper that turns one forecast period into a string. `TextContent(type="text", text=...)` wraps the readable part. `model_dump(mode="json")` produces the JSON that applications consume directly.